A help desk ticket reaches Ingrid, an IT administrator: at home, a developer's Claude Code offers to set up browser access when a task needs it, but on the work machine that offer never shows.

The offer is the install prompt titled "Claude wants to use your browser", which normally appears when Claude needs the browser and Claude Code doesn't detect the Claude in Chrome extension. Claude Code skips the prompt if the organization does either of two things. One is blocking the `claude-in-chrome` MCP (Model Context Protocol) server with the `deniedMcpServers` managed setting. The other is deploying a `managed-mcp.json` file without allowing Claude in Chrome alongside the managed set of servers. Ingrid should check both places: whether `deniedMcpServers` blocks `claude-in-chrome`, and whether a deployed `managed-mcp.json` leaves Claude in Chrome unallowed.